**Q: I've heard the Zoom Video SDK on Linux can give me each participant's audio separately as well as everyone mixed together. Is that true?**

It is. The `IZoomVideoSDKDelegate` event interface has one callback for each case, as shown in the Zoom plugin's video-sdk/linux skill (anthropics/knowledge-work-plugins). `onMixedAudioRawDataReceived` delivers the mixed audio of all participants. `onOneWayAudioRawDataReceived` delivers one user's audio and passes that user as `pUser`.

```cpp
virtual void onMixedAudioRawDataReceived(AudioRawData* data_) override {
    char* buffer = data_->GetBuffer();
    unsigned int len = data_->GetBufferLen();
    unsigned int sampleRate = data_->GetSampleRate();
    // Process PCM audio
}

virtual void onOneWayAudioRawDataReceived(AudioRawData* data_,
                                          IZoomVideoSDKUser* pUser) override {
    // Handle individual user audio
}
```

Both callbacks receive an `AudioRawData*`. The PCM data, which is raw audio samples, is read with `GetBuffer()`, `GetBufferLen()` and `GetSampleRate()`.